**Downloading and running `customer-bucket-setup-gcs.tf`**

`customer-bucket-setup-gcs.tf` comes from the Claude Console's **Connect storage** dialog when you set up a Google Cloud bucket for Enterprise Frontier Safeguards (EFS, beta). To get it, select **Terraform** in the dialog and enter your project's ID, then save the file to an empty folder. Run the setup commands from inside that folder. The dialog displays the two `terraform` commands with your own values already in them.